**When to skip programmatic tool calling**

*My agent has to think about each result before choosing the next call. Won't running the tools from a script remove those round trips anyway?*

It won't. Programmatic tool calling, the Claude API feature where Claude calls tools from code in a code execution container (`code_execution_20260120` or later), can't skip a model round trip when the next call depends on Claude reasoning about the last result. Strictly sequential workflows like yours are a weak fit.

Two other cases are weak as well. One is tools that need immediate user feedback between calls. The other is a handful of calls with small responses, particularly on a conversation's first turn, where the overhead of the container and script can outweigh what you save.